**Finding Cowork's local data on Windows and macOS**

An administrator looking for Cowork (local mode) data on a Windows computer has two paths to inspect. With the installer downloaded from Anthropic, the path is `%LOCALAPPDATA%\Packages\Claude_pzs8sxrjxfjjc\LocalCache\Roaming\Claude`, and the other candidate is `%APPDATA%\Claude`. Look in each one for `local-agent-mode-sessions`. A Mac has a single path, `~/Library/Application Support/Claude`. On either system this location is known as the Claude Desktop data folder, and it holds most, though not all, of what Cowork stores.